# Design note: two verification habits for a team that uses Claude for research

**Goal.** Prompt teammates to check Claude's output, and make the checking quick.

**Decision 1: add a pause.** We will install discernment-nudge, Anthropic's published skill that detects complex tasks and prompts Claude to offer nudges for further validation. The Anthropic Education Report "How people check Claude's work" (2026-09-10) said that the skill was tested with a few enterprises and that the results suggested pauses inserted into a workflow increase discernment, the judging of an AI output's accuracy and relevance. That evidence was described as directional only, so we will not promise a measured gain.

**Decision 2: ask for citations.** Once Claude has generated an output, the author sends this in the same conversation:

```text
For each factual claim in your answer, tell me where it came from. Quote the exact passage from the source and include the link or page number. If a claim comes from your general knowledge, label it "unsourced" so I know what to check first.
```

Authors begin with the claims marked "unsourced," then compare the quoted passages with the links or pages cited.

**How much weight the report can bear.** Its interview findings rest on self-reported accounts from Claude Academy registrants who opted in: 129 interviews were started and 94 were completed. The group skews experienced and technical, and its practices likely sit above a general-population baseline. We treat the report as a catalog of what that population does. We will not cite its figures as a benchmark for our team or as evidence of how AI users in general behave, because the report itself makes no such prevalence claim.